**Q: No `workspace_id` in my Bedrock provider block. Where do my Claude Managed Agents resources end up?**

They go in the Amazon Bedrock project called `default`. On `platform = "bedrock"`, the Anthropic Terraform provider reads `workspace_id` as the name of a Bedrock project, and `default` is the value it falls back to when the argument is absent. To work in a different project, supply that project's ID, which begins with `proj_`:

```hcl
provider "anthropic" {
  platform       = "bedrock"
  aws_region     = "us-east-1"
  aws_account_id = "123456789012"
  workspace_id   = "proj_01AbCdEf23GhIj"
}
```

Copy the ID with care, because the provider doesn't verify that the project exists.